An agent that compares supplier prices runs dozens of lookups through tools on Claude Haiku 4.5. Its author planned to append a note such as "you have about this much room left" to each tool result so the model could pace itself. The Claude API already supplies that figure. After every tool call, it gives the model an update on remaining capacity in the context window, the text the model can reference while responding:

```xml
<system_warning>Token usage: 35000/200000; 165000 remaining</system_warning>
```

This example reports 35,000 tokens used out of 200,000, leaving 165,000. The API injects the tag itself, so the developer never sends it. The update is part of context awareness, an automatic feature limited to Claude Haiku 4.5 and Claude Sonnet 4.5 (the latter retired on Anthropic-operated platforms). It lets these models manage long tasks against actual remaining space without guessing.